**Decision guide: how many companies belong in one financial request to Claude?**

The size of a request affects whether Claude can return a usable financial analysis. Match your situation to one of these cases.

**You have not run this kind of prompt before.** Send a smaller test request first, and scale up once you have looked at what comes back.

**You want detailed analysis of a few companies.** As a general guideline, keep the request to 3-5 companies.

**Your list runs to 50 or more companies.** Do not send it whole. At that size the results can be overwhelming, or the analysis can fail entirely. Divide the list into groups of 5-10 companies and merge the group results at the end.

**You have a sector in mind but no list.** A prompt such as "Analyze all REITs" (real estate investment trusts) is too broad. Choose a first group and name its members, as in "Analyze these 5 industrial REITs first: PLD, DRE, FR, TRNO, STAG." Read the initial results, then continue with further groups.

**You are unsure whether your criteria are right.** Batching helps here too. Because you review each group before starting the next, the early findings give you a chance to refine the criteria partway through. Small groups also ensure that every batch gets a thorough analysis.

| Situation | Request size |
|---|---|
| New or untested prompt | Smaller test request |
| Detailed analysis | 3-5 companies |
| Large analysis (50+ companies) | Groups of 5-10, results combined |